After months of sending weekly inventory sheets to Claude, a brewery's internal Go app has a pile of uploaded files and a hand-kept spreadsheet tracking them. The developer wants an admin screen that shows what is stored, displays details for one entry and removes the stale ones.

The Files API service in the Anthropic Go SDK has methods for this. Alongside `Upload`, `client.Files` provides four more: `List`, `Delete`, `Download` and `GetMetadata`. The admin screen's overview maps to `List`, the detail view maps to `GetMetadata`, and the remove button maps to `Delete`. `Download` is the remaining method on the same service.

All five sit under `client.Files`. The Files API is out of beta, so they are used with no beta header, which requires SDK version 1.65.0 or later.